**When a Bash command in Claude Code on the web fetches something from Anthropic's docs site, which network rules does it follow?**

It follows your environment's allowed domains, as of Claude Code 2.1.239. That release changed Claude Code on the web so that requests from Bash and other tools to non-API anthropic.com hosts, such as www and docs, go through the session's network proxy. Because the proxy handles them, the environment's list of allowed domains applies to those requests. If a tool can't reach one of those hosts, check the allowed domains first. The change covers the non-API hosts only.